**Q: I figured I could drop any Claude model ID into `fallbacks`, and that it just inherits all my request settings. Correct?**

Neither part is quite right. In server-side fallback, the Messages API beta (`server-side-fallback-2026-07-01`) that retries a refused request on another model, each requested model has a set of permitted fallback models, and every model that you name must come from that set. For example, a request to `claude-opus-5-5` can use `fallbacks=[{"model": "claude-opus-5"}, {"model": "claude-opus-4-8"}]`.

As for settings, an entry in the list can do more than name a model. It can also change settings for its own attempt, such as `max_tokens`, so a fallback attempt doesn't have to match the original request's values.